**Sideloaded versus centrally deployed manifests with the same `<Id>`**

A locally sideloaded manifest wins over a centrally deployed one that has the same `<Id>`, according to the debug command of Anthropic's claude-for-msft-365-install plugin. Sideloading means pointing Office at a manifest file on one machine, while central deployment goes through M365 Admin Center. Because the local copy takes precedence, an admin can use sideloading as a fast way to test a fix to the Claude Office add-in's manifest before re-uploading it to Admin Center.